**Q: I maintain a stream handler for the Claude API that treats every `content_block_delta` event as text. Is that a safe assumption?**

No. A `content_block_delta` event carries a delta, an incremental update to a content block in a streaming response, and text is not the only kind. The Claude documentation used in the Claude Cookbook guide "Retrieval augmented generation" (published July 2, 2024) listed two types that the event could contain: `text_delta` and `input_json_delta`. A handler should therefore check which type of delta it received before processing it, instead of assuming `text_delta`. The count of two describes the documentation at the time of that July 2024 guide.